**A second claim over a product's shape**

Evidence gathered about a copied product shape can usually serve a second legal theory besides design patent infringement, even though the two tests are different. That theory has two requirements for product configuration: non-functionality (*TrafFix Devices, Inc. v. Marketing Displays, Inc.*, 532 U.S. 23 (2001)) and secondary meaning (*Wal-Mart Stores, Inc. v. Samara Bros., Inc.*, 529 U.S. 205 (2000)). It is trade dress under 15 U.S.C. §1125(a), Lanham Act §43(a). Anthropic's `/ip-legal:infringement-triage` skill in the claude-for-legal repository raises it as a parallel track in design patent matters.